**Monitoring spec: what to collect from axt-verify and when to alert**

*Scope.* This spec covers jobs that call `axt-verify`, which verifies the Access Transparency log, a beta feature of Claude Platform read through the Compliance API.

*Collection.* Pass `--json` so that the report arrives as one JSON object on each line. Store the origin, the tree size and root hash of the verified checkpoint (the log's signed commitment), the tree size where the append-only check began, and the event counts.

| Outcome | Meaning | Handling |
| --- | --- | --- |
| Verified | A leaf rebuilt from the event is committed at its index in the signed log | Record |
| Pending | The index is beyond the latest published checkpoint | See below |
| Not logged | The event was served with no index | Human review |
| Failed | Verification failure, exit status `1` | Alert |

*Pending events.* A short pending period is normal. `run` records the event, verifies it once a checkpoint covers it, and fails it when that takes longer than 24 hours. `events FILE` has no later run to rely on. It waits up to a minute, then reports the event as not yet covered with exit status `3`. Schedule another attempt, and escalate as for status `1` when the same event is uncovered on two runs at least a day apart.

*Silent cases.* Status `0` can accompany not-logged events, and pending ones in `run`. A missing `transparency_log_leaf_index` is expected only while the organization was not enrolled or for events recorded before the log existed, so reviewers check each listed event against those periods.

*Output retention.* Keep the full output on status `1`. For a shrunken log or a failed extension proof it contains both checkpoints and the proof. For equal tree sizes with different root hashes it contains both checkpoints.